How fast can a Claude API workload get without paying more than it does now, and how fast can it get when spending may rise up to the cost limit per task? Each question receives its own answer: a best setup at or below today's cost, and a best setup inside the limit. Picking this pair of results is the fifth stage of a measured latency search.